**How a Linked billing authorization uses five standards**

Claude Platform OAuth, a Beta Service whose endpoints and behavior can change, builds on published RFCs. Following one Linked billing authorization from start to finish shows where each applies.

The base is OAuth 2.0 (RFC 6749). It governs the authorization code flow as a whole, the token endpoint at `https://auth.claude.com/v1/oauth/token`, and error responses.

Before the customer's browser goes anywhere, your back end makes a pushed authorization request, or PAR (RFC 9126). It sends the authorization parameters to `auth.claude.com` and receives a `request_uri`, which it then uses in the browser redirect. Linked billing requires this step, and the endpoint is `https://auth.claude.com/v1/oauth/par`.

The authorization request must also use PKCE (RFC 7636) with the `S256` method. That rule is wider than the PAR rule: it covers every authorization request, whether or not billing is involved. A missing PKCE challenge produces `invalid_request`.

At the PAR endpoint, your back end authenticates the app with JWT client authentication (RFC 7523). It sends a client assertion, a short-lived JWT signed by your identity provider. The same method applies at the token and revocation endpoints. A confidential client can send `client_secret` in the request body instead.

When the browser comes back to your app, the redirect carries an `iss` parameter. This is authorization server issuer identification (RFC 9207), and it applies to every redirect to your app, including those that report an error. The flow then continues with the code exchange at the token endpoint.